**In my stream handler, can I count on having fresh cost numbers by the time a Managed Agents session reports that it went idle on its budget?**

Yes. A Claude Managed Agents (beta) session emits a `session.usage` event, a snapshot of its cumulative usage and list cost, immediately before it goes idle. This happens whatever the stop reason, so it isn't specific to budgets.

For a session that reaches its budget, the usage event always comes immediately before the `session.status_idle` event whose `stop_reason` is `budget_reached`. Your handler can keep the latest `session.usage` event and read its `list_cost` when the idle event arrives. The event appears in both the session stream and the events list, so code that isn't streaming can find it in the list.